Production studio and broadcast features of the Zoom Meeting SDK map to `GetMeetingProductionStudioController()` and `IMeetingProductionStudioController`, by the account of the Zoom plugin's singleton hierarchy guide in anthropics/knowledge-work-plugins. That guide maps remote support features to `GetMeetingRemoteSupportController()` and `IMeetingRemoteSupportController`. It assigns Advanced Audio Networking to `GetMeetingAANController()`, the getter for `IMeetingAANController`. Each one sits in the guide's Windows-only group rather than its cross-platform group.